After two days building a scheduling feature with Claude Code, Rahul worries that he and the session are too close to it to see mistakes. His next feature also needs design, build and test stages kept apart.

Anthropic's Claude Code subagents guide offers two patterns using subagents, isolated Claude instances with their own context windows. In "independent review," a review subagent evaluates the code without knowing what tradeoffs were considered, what approaches were rejected, or what assumptions were made. That outside view surfaces issues the main conversation might miss. In a "pipeline workflow," subagents are chained with explicit handoffs between phases, so each stage gets focused context. The design subagent isn't distracted by implementation concerns, the implementation subagent works from a clean spec, and the testing subagent evaluates the result independently.